Deferring a tool does not always put it out of reach. In some Claude API requests a definition marked `defer_loading: true` can be discovered and called while its backend is still offline. Those requests omit the definition until the turn the tool works, then append it as deferred with a `tool_addition` block in a `role: "system"` message (beta `mid-conversation-tool-changes-2026-07-01`). Appending this way keeps reasoning intact on models with preserved thinking, Sonnet 5.5+ and Claude Mythos 5.2 included, where edits to earlier content invalidate thinking blocks. The condition that triggers this rule is the presence of the tool search tool in the request.